A senior developer insists he would spot a destructive command in an approval box better than any automated filter. His teammate wants numbers to test that belief.

Anthropic reported a direct comparison in August 2026. In a controlled study, 1,053 paid testers used Claude Code in a test environment, and one permission prompt per session was swapped for a clearly dangerous command. The testers caught it 13.6% of the time, 143 of 1,053. Auto mode, which routes tool calls through a classifier instead of prompting, blocked 89% of the same commands, 937 of 1,053. Compared head to head, auto mode blocked 800 commands that a human approved, while humans blocked only 6 that auto mode allowed. The testers were not working in their own codebases or on real projects.